Someone who has to leave setup partway does not lose earlier answers. Saying "stop", "pause" or "let me come back to this" saves progress, and running `/employment-legal:cold-start-interview` again brings this greeting: "Welcome back. You paused at [section]. Your earlier answers are saved. Pick up where we left off, or start over?" Claude is instructed to leave answered questions alone rather than repeat them. The pause-and-resume rule is in the cold-start-interview skill of the employment-legal plugin, found in anthropics/claude-for-legal on GitHub.